**Q: I was browsing Anthropic's financial-services repo on GitHub and found something called client-review. What is it for?**

It is a skill in the meeting-prep-agent plugin of the anthropics/financial-services repository, defined in `plugins/agent-plugins/meeting-prep-agent/skills/client-review/SKILL.md`. The skill prepares an advisor for a wealth-management client review meeting. It pulls together account data and turns it into a concise, meeting-ready format with four main parts: a portfolio performance summary, an allocation analysis, talking points and action items. The repository's README says its agents draft work product for review by a qualified professional, and that nothing in the repository is investment, legal, tax or accounting advice.